# Reference card: four meanings of "too large" for a Claude image

An image sent to Claude can be oversized in four separate ways, each with its own limit.

| Check | Limit |
| --- | --- |
| File size | 10 MB base64-encoded on the Claude API and Claude Models on Google Cloud (Google managed); 5 MB base64-encoded on Amazon Bedrock; 10 MB on claude.ai |
| Absolute dimensions | 8000x8000 px per image |
| Many-image dimensions | A stricter limit on every image once an API request has more than 20 |
| Native resolution | The model's long-edge limit and its limit on visual tokens (28×28-pixel patches) |

**Many-image rule.** A violation returns an `invalid_request_error` that references "many-image requests" and reports the pixel limit in force. History counts: resent images from earlier turns and images inside `tool_result` content, such as screenshots for the computer use tool, add to the total. PDFs and other document blocks add to it as well on Amazon Bedrock and Claude Models on Google Cloud (Google managed).

**Native resolution rule.** Exceeding either model limit has three possible outcomes:

- By default, the image is downscaled to the biggest size within the limits, with its aspect ratio preserved. Token cost is capped as a result.
- If the image block's `transformations` field is set to reject oversized images, the request returns an error and no downscaling occurs.
- If the image is a screenshot or zoom image returned to the computer use or browser use toolsets, the API answers with a validation error. Resize such images in the application before returning them.